**What can the file analysis sandbox write to and reach?**

*When Claude runs advanced file analysis in a chat on Claude Desktop on 3P, where can it write? And is it offline?*

In Claude Desktop on third-party (3P), the advanced file analysis sandbox in Chat writes only inside the session directory. Specifically, it writes only to the conversation's `outputs/` directory, the scratch space that holds the files Claude creates during that conversation.

The write limit doesn't make the sandbox offline. Commands in the sandbox can reach the hosts listed in the `allowedEgressHosts` setting, so sandbox network access is one of the routes by which conversation content can leave the device.